**`networking` on a vault credential**

A vault environment variable credential in Claude Managed Agents (beta) has its own `networking` setting (`Networking` in C# and Go), which decides the hosts whose requests receive the real secret. Set it to `limited` and list the exact hosts the key is for. Responses reach the sandbox unredacted, so avoid wildcards, shared-hosting domains and hosts that echo request headers. With `unrestricted`, Managed Agents swaps the real secret into requests to any host the environment lets the sandbox reach.